# Decision guide: Chat and Cowork unified and Claude Science

The standard set-up of Claude Science (beta) in Claude relies on an organization setting called **Chat and Cowork unified**. If it's off, an admin has three paths. Organizations with zero data retention for Claude Code follow separate steps instead, and those with HIPAA compliance enabled begin with their own. Review your Claude settings first in every case, because some settings from the standalone Claude Science app don't carry over, and features like scientific database search and remote compute may be unavailable to you.

**Give it broadly.** In **Organization settings > Capabilities**, check that **Cloud code execution and file creation** is on, then turn on **Chat and Cowork unified**. Everyone with a User, Admin, or Owner role receives it, whether or not they use Claude Science.

**Leave some members out (Enterprise).** Before turning it on, give those members a custom role with the features they need, set their role to **Custom**, and confirm that none of their custom roles includes **Chat and Cowork unified**. If a list of custom roles appears, uncheck those that shouldn't get it.

Members on custom roles who do need Claude Science require **Chat**, **Code execution and file creation**, and **Chat and Cowork unified** in **Organization settings > Roles**. An edit to a role affects everyone who holds it, so to reach only your scientists, create a new role and assign it to a group containing just them. Their other permissions remain. New roles begin with all your organization's models, so repeat any model or effort limits on the **Models** tab.

**Keep it off.** Set up Claude Science for Cowork, which has fewer features. This replaces both turning on the setting and the standard **Set up** flow.